**Claude Code native install (macOS, Linux, WSL)**

The native install is the recommended method for installing Claude Code. On macOS, Linux and WSL, it is one command run in a terminal:

```bash
curl -fsSL https://claude.ai/install.sh | bash
```

A native installation updates itself automatically in the background, so it stays on the latest version of Claude Code. Windows PowerShell and Windows CMD have their own native install commands, which differ from this one.